Deny the entire resource, not a piece of it, before rolling self-hosted Claude Managed Agents back to 0.18.0 or earlier, if your own authorization service currently denies only that piece. The reason is the scope of what those releases ask. They never query the service about parts of a resource such as a memory store, only about the resource as a whole.